A wall-mounted screen in a drone-photography studio shows Claude token usage, and a timer re-fetches the report every five seconds. The developer also wonders whether the initial load, which spans many pages, needs pauses between them.

The two patterns have different guidance on Claude Platform's legacy Admin API reports, `GET /v1/organizations/usage_report/messages` and `GET /v1/organizations/cost_report`. Repeated polling should stay at about once a minute, so the timer belongs at roughly 60 seconds. Paging through one result, by following `next_page` while `has_more` is true, can go faster than that.

Little is lost by slowing the timer. `usage_report/messages` lags by about 30 minutes and shows a bucket only after it ends, and the smallest `bucket_width` is `1m`. `cost_report` is daily and stops at the last UTC midnight.